**We moved between warehouses and kept tripping over different date functions. Does `/write-query` account for differences like that, or does it write generic SQL?**

It is meant to account for them. The `/write-query` skill in Anthropic's Data Analyst plugin tells Claude to apply the syntax and functions of your particular SQL dialect, and it names date functions, string functions and window syntax as things that should be dialect-appropriate. For the details, it points to another skill, `sql-queries`. Claude is also told to note any performance features specific to the dialect. The two examples given are Snowflake clustering and BigQuery partitioning.